To supply `$.telemetry` on engines that lack it without overriding an engine that has its own, Claude Code's `telemetry` mod relies on spread order. Its noun is spread first and the layer beneath is spread last, so an existing `telemetry` wins and every other entry from below stays as it was:

```js
{ ...{ telemetry }, ...beneath }
```

This object is what the mod hands up from its `engine.create` hook, the same hook where it constructs the sender over `await next(e)`.